The log line `tls handshake failed`, written by the proxy of an MCP tunnel on Claude Platform (research preview), appears when Anthropic rejects the proxy's certificate. The rejection happens during inner TLS, the TLS connection from Anthropic to your proxy. That is the second of the three layers where a tunneled request can fail, after the outbound connection to the tunnel edge and before routing and IP validation toward the upstream MCP server.